# Cleanup task: splitting one tangled statement into two

A small service on Claude Platform on AWS uploads documents through the Files API and also manages user profiles. Its IAM policy had one `Allow` on `aws-external-anthropic:*File`, which someone assumed would handle both jobs.

The pattern handles each job only partly. On the Files side it matches `CreateFile`, `GetFile`, and `DeleteFile` and misses `ListFiles`, whose name ends in "files". On the profile side it matches `CreateUserProfile`, `GetUserProfile`, `UpdateUserProfile`, and `DeleteUserProfile` by accident, since action matching is case-insensitive and "Profile" ends in "file".

**Statement one** spells out `CreateFile`, `GetFile`, `ListFiles`, and `DeleteFile`, so it affects the Files API and nothing else.

**Statement two** is built from the profile routes that the service calls:

| Method and path | Action |
| --- | --- |
| `POST /v1/user_profiles` | `CreateUserProfile` |
| `GET /v1/user_profiles` | `ListUserProfiles` |
| `GET /v1/user_profiles/{id}` | `GetUserProfile` |
| `POST /v1/user_profiles/{id}` | `UpdateUserProfile` |
| `DELETE /v1/user_profiles/{id}` | `DeleteUserProfile` |
| `POST /v1/user_profiles/{id}/enrollment_url` | `CreateUserProfileEnrollmentUrl` |

The enrollment URL route has a dedicated action, so the service needs `CreateUserProfileEnrollmentUrl` in addition to `CreateUserProfile` if it calls that route.

Statement two must use `Resource: "*"`. All six user profile actions are account-scoped, as `ListWorkspaces` is, and a statement that names a workspace ARN as its resource grants none of them.